**How do I know the Mac is ready for the worker?**

*The `memory` directory exists and `/etc/synthetic.conf` has its `mnt` line. I'm self-hosting Claude Managed Agents with memory stores (beta). What's left?*

Two commands remain. The first creates the `/mnt` link from the line you added, and no restart is involved:

```bash
sudo /System/Library/Filesystems/apfs.fs/Contents/Resources/apfs.util -t
```

The second checks the outcome:

```bash
ls -ld /mnt /mnt/memory
```

Look for two things in the listing. Line one should end with `/mnt -> System/Volumes/Data/mnt`, which confirms the link. Line two should name the worker's user as owner of `/mnt/memory`. Once both match, start the worker.